A geometer posed a claim for all dimensions. Midway through an automated attempt she sees that the recorded target covered only dimension three, and that it was already proved. She needs the verdict to be about her actual claim.

The math-proof plugin's siege skill (`/math-proof:siege`) handles this by replacing the goal. Its judge sub-agent is told to replace a goal that turns out false, ill-posed or already known, and also one that is narrower than or different from the claim the problem poses. In that last case the posed claim becomes the goal, even if the narrower one was PROVED, because on a problem that fixes its claim the verdict is about that claim.

In the claims ledger, the judge retracts the old `[GOAL]` line, re-enters what it proved as an ordinary untagged PROVED line if the proof stands, and then writes the new goal.